**Bug bounty rules for the `ant` CLI: they're on HackerOne rather than in the repo, correct?**

Correct. The security policy of anthropics/anthropic-cli, the GitHub repository for Anthropic's `ant` command-line tool for the Claude Platform, has a short part headed "Anthropic Bug Bounty." It does not list the rules itself. It says that the guidelines of Anthropic's Bug Bounty Program are defined on Anthropic's HackerOne program page, at https://hackerone.com/anthropic. HackerOne is also where the same policy says Anthropic's security program is managed. A researcher who wants the bounty guidelines should therefore read that program page, because the repository's SECURITY.md file only links to it.